**If I join Anthropic's jailbreak bounty, do I pay for all the model calls myself? And if access is free, can I use it for my side project too?**

Participants in Anthropic's Model Safety Bug Bounty Program get access to a free model alias to support their red-teaming, that is, their attempts to break the safeguards. The alias reflects the model and the classifiers that are live on Anthropic's latest, most advanced model, so you are testing against what is deployed. The side project is not allowed. Use of the free alias must be limited to performing authorized red-teaming activities. Access comes with acceptance into the Program, which is run through HackerOne and looks for universal biological jailbreaks of the Constitutional Classifiers.